where-is-my-order is a skill in the Order Management for Etsy plugin, listed in the Claude marketplace. It answers an Etsy buyer who asks where the order is, when it ships or whether it is lost, and it uses the real order status to do so. The skill is meant for when a seller gets a delivery question or wants a reply about a late parcel.